The automated test for a knitting-pattern resizer fails at random. It asserts that Claude streams exactly three status lines and that one contains the word "gauge". Sometimes it sees more, sometimes none, and the phrasing keeps shifting.

The test assumes guarantees that thinking titles don't give. Titles are short lines saying what Claude is working on, streamed through a Messages API beta (`thinking.display` set to `"titles"`, plus the `thinking-display-titles-2026-12-01` header). A thinking block can hold several titles or none, and their wording, number and language can change.

Two rules follow for the app. It should show its own indicator, such as a spinner, until a title arrives, because a block may never produce one. It should also display titles as they come and never parse them, which means the count and keyword assertions should be removed from the test.